How many pages can a coding-bootcamp assistant read per student before the monthly allowance runs out? The course's engineer needs a rough figure, since the assistant opens short tutorials as well as long library references.

Claude's web fetch tool adds no charge beyond standard tokens on the Claude API, so page size drives the estimate. An average 10 kB webpage uses roughly 2,500 tokens, and a large 100 kB documentation page uses roughly 25,000. Ten tutorials therefore cost about as much as one long reference.

To compare the plan with reality, she can log the fetch count, which each response reports in `usage.server_tool_use.web_fetch_requests`:

```json
{
  "usage": {
    "input_tokens": 25039,
    "output_tokens": 931,
    "server_tool_use": {
      "web_fetch_requests": 1
    }
  }
}
```

The `max_content_tokens` parameter limits oversized fetches.